**Picking a WSL 2 distribution with a centered prompt box**

To make a new Code tab session run inside an installed WSL 2 distribution, first look at where Claude Code Desktop for Windows has placed the prompt box. With the box in the middle of the window, the distributions are listed in a submenu named **Other machines**. There are two routes to it. The usual one is the second control beneath the box, the **Runs on** menu. If that menu isn't visible, use the first control, the folder menu, and go to **Environments > Other machines**.